**Q: Our MCP server writes tasks to an eventually consistent store. Can we hand back the task ID immediately and let clients retry until it shows up?**

No. SEP-2663, the MCP Tasks Extension proposal (created 2026-04-27, Final), says a server MUST NOT return `CreateTaskResult`, the response that hands the client a `taskId`, until the task is durably created. Durably created has a concrete test: a `tasks/get` request for the returned `taskId` would resolve.

Your setup is addressed directly. In eventually-consistent environments, the server MUST wait for consistency before it responds. The requirement means clients never need to poll speculatively to find out whether the task exists yet. Consult the current MCP specification for any changes made after the proposal was finalized.